The `/commercial-legal:customize` skill, part of the commercial-legal plugin in Anthropic's claude-for-legal repository, carries the guardrail "Never delete a section." It applies to the commercial contracts practice profile that the skill edits. When a user asks to "remove" something, Claude is told to keep that part of the profile, set it to `[Not configured]`, and explain what that state means for the plugin's behavior.